Keeping Code sessions from sending Auto mode review details, such as folder paths and a user name, to the provider calls for turning off **Allow Auto mode** in Claude Desktop on 3P with Amazon Bedrock before February 16, 2027. Claude Code's built-in safety check ends that day. A variable that some organizations depend on for this no longer prevents the review request afterward, even at `0`: `CLAUDE_CODE_AUTO_MODE_SERVER`.